**Q: CRED and Claude: what were the results, in short?**

Anthropic's customer story on CRED, the Indian fintech company, lists four results from using Claude across the software development lifecycle:

- 2x faster execution speed for delivering features and fixes
- a 10% increase in test coverage across existing codebases
- greater testing and observability coverage
- independent end-to-end project delivery for initiatives that had previously been lower priority

Only the first two come with figures. The gain in testing and observability coverage and the independent delivery of lower-priority projects are described in words, without a number attached.